**What summary indexing aims to achieve**

Summary indexing, as presented in the Claude Cookbook retrieval augmented generation (RAG) guide of July 2, 2024, embeds a Claude-written summary alongside each document chunk. Its goals are to capture the essence of the chunk more effectively and to supply extra context during both the embedding and retrieval phases, which should yield more informative embeddings. Better matching of relevant documents to user queries is described as a potential result of the technique, not a guaranteed one.